**The add-on that keeps coming back**

Diego writes firmware and finds one Claude Code plugin distracting, so he turns it off in his personal config at `~/.claude/settings.json`. The next session, it loads anyway. He edits the file again and gets the same result.

His edit is overridden because Claude Code reads more than one settings source, and another source can re-enable a plugin a user disabled. One such source is managed settings, the policy an organization delivers to its machines. Its `enabledPlugins` key names plugins to install and enable, and a managed entry there can force-enable a plugin even when the user's file disables it.

To see which source is responsible, Diego can run `/plugin` or `claude plugin list`; both name the source that re-enabled it. If it turns out to be a managed `enabledPlugins` entry, the change belongs to his administrator rather than to his own file.